**`claude plugin validate`**

`claude plugin validate` is a shell command that takes a mod's directory and shows the mod the way Claude Code sees it. A mod is a plugin whose hooks module handles events, for Claude Code v2.1.287 or later.

```bash
claude plugin validate ./first-mod
```

The command checks the manifest and applies to the hooks module's source the same static analysis Claude Code performs when loading a mod. It does not run the mod's code and does not start a session. A successful run prints `✔ Validation passed`.